**Validate tool calls** makes Inference hooks, available to Claude Enterprise organizations, send the tool calls in each of Claude's responses to your AI security server. The calls wait for the server's allow or deny verdict before they run. A new configuration has the switch on by default, but it has no effect while **Enforce verdicts** is off. It also works only while **Check prompts and tool calls** is on.